**`validateChainPermissions(operations, tokenScopes)`**

`validateChainPermissions` belongs to the chain validation pattern in the Zoom plugin's authorization-patterns reference, which is written for a developer's own backend. It checks permissions for a multi-step Zoom operation before any step executes. The function gathers every operation's `requiredScopes` into a Set and compares them with `tokenScopes`.

```javascript
async function validateChainPermissions(operations, tokenScopes) {
  const allRequiredScopes = new Set();
  
  for (const op of operations) {
    for (const scope of op.requiredScopes) {
      allRequiredScopes.add(scope);
    }
  }
  
  const missingScopes = [...allRequiredScopes].filter(
    scope => !tokenScopes.includes(scope)
  );
  
  if (missingScopes.length > 0) {
    return {
      valid: false,
      missingScopes,
      message: `Cannot complete operation chain. Missing scopes: ${missingScopes.join(', ')}`
    };
  }
  
  return { valid: true };
}
```